**We run Claude Code through Amazon Bedrock. I have `promptSuggestionEnabled` set to `true`, so suggestions should show up, right? They never do.**

On Bedrock that key does nothing. Prompt suggestions, the grayed-out predictions in Claude Code's prompt input, need a claude.ai or Console account with telemetry on. The `promptSuggestionEnabled` setting has no effect on Amazon Bedrock, Google Cloud's Agent Platform, and Microsoft Foundry. The same applies whenever telemetry is turned off, such as by `DISABLE_TELEMETRY`.

In all of those cases, the only way to turn suggestions on is the environment variable:

```bash
CLAUDE_CODE_ENABLE_PROMPT_SUGGESTION=1
```

Set that variable to `1` for your Bedrock session, since changing the key in a settings file won't help.